A newly hired attorney tries to run legal research through Claude on her first day, and it fails. She isn't sure whether her account includes the service or whom to ask.

The support email for CoCounsel Legal is cocounselsupport@tr.com, and entitlement or access questions are directed there. The plugin's Westlaw Deep Research skill, `cocounsel-legal:deep-research`, tells Claude to share this contact if the system fails or the user has questions about access. Claude is also to share the subscription requirement, which is a CoCounsel Legal subscription with the MCP connector enabled for the user's account, and the provider's name, Thomson Reuters. Three policy links complete the information:

- Privacy: https://www.thomsonreuters.com/en/privacy-statement.html
- Terms: https://www.thomsonreuters.com/en/terms-of-use.html
- Accessibility: https://www.thomsonreuters.com/en/policies/accessibility.html

Her question about what her account includes is an entitlement question, so it belongs at the support address.